**Asked by a data scientist:** I heard Claude Sonnet 5 is better at finding bugs. How can a better bug-finder score lower recall on our benchmark, where the prompt says "be conservative"?

**Answer:** Your benchmark counts what gets reported, which isn't the same as what the model finds. Given a conservative review prompt, Claude Sonnet 5 might identify a bug and then leave it out because it falls below the stated bar. Precision, the share of reported findings that are real, typically rises as a result. Measured recall, the share of real bugs reported, can fall even though the model's underlying bug-finding ability has improved. Both observations can hold at once, so try a prompt that asks for every issue and measure again on a subset of your test cases.